**`form_input` (Claude Messages API browser toolset)**

`form_input` is an action in the browser toolset of the Claude Messages API that sets the value of a form element. It handles four kinds of element: input, textarea, select and checkbox. The kind of value depends on the element, since a checkbox takes a boolean and a select takes an option value or option text. The input type is `BrowserFormInputInput`.

```
name: "form_input"
input: BrowserFormInputInput
toolset_name: "browser"
```